**Got `cannot_sign_out_membership_admin` back. My key works on other members, so why not this one?**

The cause is the target's role combined with what the key's user is allowed to do. The Claude API's Sign Out User endpoint, `POST /v1/organizations/users/{user_id}/sign_out`, returns `403` with `cannot_sign_out_membership_admin` when two things are true: the member you named is a membership admin, and the person your API key or token belongs to is not allowed to sign out membership admins.

You'll find the code at `error.details.error_code` in the response body. The endpoint is in beta for Claude Enterprise organizations and needs the header `anthropic-beta: admin-user-sign-out-2026-10-08` on every request.